"The AI investment firm," Anthropic's guide, keeps agents out of production paths. Agents that investigate execution problems work with read-only access, which lets them view systems without changing them, and they stay out of the latency-critical path. When such an agent has a fix, the guide says it is proposed as a pull request, a suggested code change, for an engineer to review.